Your own certificates are a supported alternative in a Claude Enterprise MCP tunnel, the feature that adds private Model Context Protocol (MCP) servers to claude.ai as custom connectors. With them, the setup component, `setup`, doesn't use the tunnel certificate API, which is in beta. Supplying them doesn't remove the rules: certificate requirements apply to both your certificate authority (CA) and the proxy's server certificate. Certificates expire, so track their expiry dates together with those of the tunnel's tokens.